**Connected, but every tool call fails**

A managed MCP server can look connected in Claude Desktop while its tool calls fail and no new sign-in prompt appears. One cause is a token refresh that the identity provider turned down with an error Claude Desktop regards as temporary, which leads it to retry repeatedly. The detail you need is in the identity provider's own sign-in log: find the refused request there and fix the problem it describes. This case is identified in `main.log` by an OAuth code like `invalid_request` in `reason`, attached to `mid-session refresh did not rotate`.